A DevOps engineer at a fintech startup is writing an integration test. It makes a throwaway grouping of plugins, repositories and credentials in the company's Claude setup, and he plans to remove the grouping during teardown.

That grouping is a Claude Tag bundle, a resource with plugins, repositories and credentials beneath it. His teardown needs rethinking, because in the Anthropic TypeScript SDK the beta resource `client.beta.organization.claudeTag.bundles` has no `delete` method. It offers `create` (POST) and `list` (GET) on `/v1/organizations/claude_tag/bundles`, plus `retrieve` (GET) and `update` (POST) on `/v1/organizations/claude_tag/bundles/{bundle_id}`.

```typescript
await client.beta.organization.claudeTag.bundles.create({ ...params });
await client.beta.organization.claudeTag.bundles.update(bundleID, { ...params });
```

He could create one test bundle and edit it on later runs. `create`, `retrieve` and `update` return `BetaClaudeTagBundle`, and `list` returns `BetaClaudeTagBundlesPageCursor`.